**I expected Claude to summarize what it had as it neared our call cap. We got nothing back instead. Is that a bug?**

That is how a stop works. A cap on calls, a task timeout and `max_tokens` are all stops, enforced from outside the model by your code or by the Claude API. Claude can't see a stop, so it can't pace itself to one, and a stop used alone ends the task with no answer. Pair each stop with the signal that counts the same unit: a last-call message for a call cap, the elapsed time for a timeout, a task budget for `max_tokens`. Before adding one, check the target model, since some Claude models read harness text inside or straight after a tool result as a possible prompt injection.